Claude has told Kwame's recipe-archive app which tool it wants to use and with what inputs, but nothing happens next. His Python code has no step that actually runs the requested action on the tool server.

The missing step belongs in his Model Context Protocol (MCP) client, the code that connects the application to an MCP server. The Claude Academy course on Claude with Google Cloud's Vertex AI adds this method to its custom Python client class:

```python
async def call_tool(
    self, tool_name: str, tool_input: dict
) -> types.CallToolResult | None:
    return await self.session().call_tool(tool_name, tool_input)
```

The method takes the tool name and a dictionary of input parameters provided by Claude. It passes both to `call_tool` on the client session, the MCP Python SDK's connection to the server, and returns the result, typed as `types.CallToolResult | None`.